### `SDKControlGetContextUsageResponse` (TypeScript Agent SDK)

`SDKControlGetContextUsageResponse` is the return type of `getContextUsage()` in the TypeScript Agent SDK, the package `@anthropic-ai/claude-agent-sdk`. When the method's optional `detail` argument is left at its default, the response includes the payload that Claude Code renders for the `/context` command in an interactive session. That payload has token counts, and it also has display fields such as `color` and `gridRows`, which Claude Code uses to draw the `/context` usage grid.

```typescript
// q is the Query object that query() returned
const usage = await q.getContextUsage();
console.log(usage.totalTokens, usage.gridRows);
```